The author of a supervisor program that launches sandboxed workloads needs to detect the moment the request-approval process crashes, and to know what happens to traffic in flight. With srt-proxy from Anthropic's Sandbox Runtime, that process is the decider, and the supervisor is the embedding host that runs both it and the proxy. When the decider dies, pending requests get 503 and the proxy exits; it never forwards a request with no decider. The host notices through the proxy's exit. It also notices through its own end of the lifeline (the pipe whose read end is passed as `--lifeline-fd`) and of the decider streams (passed as `--decider-fd`, or as `--decider-in` and `--decider-out`).